Yesterday Claude filled out a web form for Tomasz, a recruiter on a paid plan, from a chat in the Claude Desktop app. Today he opens a new chat and browser control isn't active. The Claude in Chrome connector, which links the desktop app to the Chrome extension that lets Claude act on websites, is disabled by default and must be enabled manually for each conversation.

When a teammate asks how to connect it, Tomasz lists the steps in Claude Desktop:

1. Click your initials in the lower left corner and select "Settings."
2. Find Claude in Chrome in the list and click "Configure."
3. Toggle the connector on, then download and install the extension if you haven't already.

These steps add Claude in Chrome to the "Connectors" drop-down on chats, which is where Tomasz turns it on for today's conversation.